**Advice column: a connector developer with two goals**

*"We build a connector and a web app, and nearly all of our users have Claude accounts. We want sign-in with Claude now and customer-paid usage later. What does each path involve? Our back end gets its tokens from a less common identity provider."*

Both goals fall under Claude Platform OAuth, which is a beta. Expect endpoints, parameters, and behavior to change, and know that it might not be suitable for production use.

For the first goal, the feature is Signing in with Claude. Set up an OAuth app (your product's registration with Anthropic) for sign-in. You then have two ways in to offer: sign-up from your connector and sign-in from your product. Since you have a connector as well as a web app, both are relevant to you. When you want any Claude user to be able to use the app, publish it for review.

The second goal is Linked billing, where customers pay for the Claude usage in your product through their own Claude organization. It has its own setup path, and your side must bring two pieces: an OAuth app and an identity provider that issues tokens to your back end.

Your provider's popularity isn't the test. What matters is whether it is an OpenID Connect issuer, because any OpenID Connect issuer works. Through Workload Identity Federation, your back end can use a token from that provider to authenticate its requests to `auth.claude.com`. Setup guides exist for common providers, so check whether yours is among them.